**A yes/no flag that can't describe a museum job**

A museum's digitization tool has an agent draft captions for thousands of scanned photographs. The developer stores one boolean, `is_running`, so a job on hold looks exactly like a finished one.

In Claude Managed Agents (beta), the program an agent writes to run many agents is a workflow, and one execution of it is a workflow run. A run has three states, so the field needs three values:

- **Running:** the usual start when the agent starts the run.
- **Idle:** paused. A run starts here when the agent starts it after the session's budget is reached, and reaching the budget, for example, moves a running run here.
- **Ended:** the run is over.

Raising or removing the budget makes an idle run go again, unless an interrupt paused it too.